# Two consistency models in the MCP Tasks Extension

The Tasks Extension for the Model Context Protocol (MCP), as proposed in SEP-2663 (created 2026-04-27, Final, and kept as a historical record rather than as the current specification), treats its operations differently depending on whether the client's next step hinges on their outcome.

Task creation is strongly consistent. When a server chooses to run a `tools/call` asynchronously, it responds with a `CreateTaskResult` that holds a `taskId`. The server MUST NOT send that result until the task is durably created, and the test for durability is concrete: a `tasks/get` for the returned `taskId` would resolve. A server in an eventually-consistent environment MUST wait for consistency before it responds.

Without that rule, a client whose first poll found nothing could not tell a silently dropped task from one that did not exist yet, and it would have to poll speculatively. The guarantee adds latency in distributed systems that did not already work this way. In return, clients become simpler and one source of undefined behavior disappears. Long-running operation APIs typically make the same promise: an acknowledged operation can be found at the polling endpoint.

`tasks/update` and `tasks/cancel` are eventually consistent instead. The weaker model is workable for them because client behavior is not contingent on their results, and polling can continue whichever way they turn out.

Cancellation shows what this means in practice. A server may record a `tasks/cancel` request and acknowledge it while the worker has not yet transitioned the task. The acknowledgment therefore cannot be read as a strongly consistent statement about the task. A client that wants the status after cancelling asks for it with `tasks/get`, on the code path it uses for every other observation of state.